The analysis tool was a built-in feature of Claude.ai that Anthropic introduced on October 24, 2024. It enabled Claude to write JavaScript code and to run that code inside Claude.ai. With it, Anthropic said, Claude could process data, conduct analysis and produce real-time insights. The announcement presented the feature as building on the coding and data skills of Claude 3.5 Sonnet.